**Using `agent.multiagent` to find what else to pause**

`agent.multiagent` on a session (`Agent.Multiagent` in the C# and Go SDKs) tells you whether a coordinator uses a given agent as a subagent on a self-hosted Claude Managed Agents server. Pause every coordinator whose sessions have the agent there. Pausing the subagent alone leaves the coordinator's session unpaused, its sandbox can keep its access, and the subagent's calls can start or finish even at `paused`. The list of the agent's sessions won't help, as it omits those coordinator sessions.